**Q: What gets retained when I send Claude a raw JSON schema for structured outputs? And is strict tool use treated differently?**

Structured outputs with a raw JSON schema have qualified eligibility for zero data retention (ZDR). Neither your prompts nor Claude's outputs are stored. The one thing that is cached is the JSON schema, which is kept for up to 24 hours counted from its last use. Restrictions apply to Covered Models.

Strict tool use, which you enable by setting `strict: true` on tools, falls under these same terms. It runs through the same grammar pipeline as structured outputs, so the retention note for raw schemas on Claude Platform covers it too.